# Helper calls that produce no network traffic

Several methods on the SDK helper for message threads change local state only. (Message threads are a Claude Messages API beta, header `message-threads-2026-08-12`. A first *create* request stores the conversation, and *continue* requests then send just the new messages.) Knowing which calls are silent explains when a request, or an API error, can occur.

**Staging messages.** `thread.append(...)` adds messages to the thread without a request. C# and Go spell it `thread.Append(...)`, and PHP `$thread->append(...)`.

**Adjusting fields.** `thread.update(...)` also sends nothing, and its effect lasts for all turns that follow rather than just the next one. The forms vary:

| SDK | Form |
| --- | --- |
| C# | `thread.Update(p => p with { ... })` |
| Go | `thread.Params.MaxTokens = ...` |
| Java | `thread.update(b -> ...)` |
| PHP | `$thread->update([...])` |

Limits apply when the next turn runs. After a thread's first response, a turn with altered `system` or `tools` is refused by the helper. A turn that alters a fixed field, one whose value must match what the API stored with the thread, is rejected by the API.

**Copying.** `thread.fork()` (`thread.Fork()` in C# and Go, `$thread->fork()` in PHP, `thread.fork` in Ruby) duplicates the conversation, the fields and the request options silently. Traffic starts with the copy's first turn, which uploads the entire conversation as a fresh create request. From that point the original and the copy are independent.

**Deferred sending in C#.** One method that does send is delayed in one language: the C# `thread.SendStreaming(...)` issues its request only when reading of the stream begins.